A high school science department head has been reading through anthropics/k12-teacher-skills, the GitHub repository of agent skills included with Claude for Teachers. She has an idea for a change but is unsure whether it suits the project. Nothing is broken, and she has no edit ready to submit. She just wants to ask someone.

The repository's CONTRIBUTING.md has a short entry headed "Questions", and its whole instruction is: "Open a discussion on GitHub." That is the channel for her. The same document gives other routes for other needs: issues, including bugs, are reported by opening a GitHub issue, and changes are submitted as pull requests. Since what she has is a question, she opens a discussion on GitHub and asks it there.